# Build conventions for projects that depend on the Anthropic Java SDK

These rules apply to any Gradle or Maven project that calls the Claude API from Java.

**Rule 1: always declare the core artifact.** It is `anthropic-java` in the group `com.anthropic`. In Maven, version 3.27.0 looks like this:

```xml
<dependency>
    <groupId>com.anthropic</groupId>
    <artifactId>anthropic-java</artifactId>
    <version>3.27.0</version>
</dependency>
```

**Rule 2: treat add-ons as additions.** Two kinds of functionality are published as separate artifacts: cloud platform integrations and the client-side MCP (Model Context Protocol) helpers. The core artifact stays in the build when either is added, since it is the one that provides `AnthropicOkHttpClient`, the class used to create a client.

**Rule 3: keep versions identical.** An add-on uses the same version as `anthropic-java`. A change that edits one version string edits the other too. With the MCP helpers, a Gradle build has two matching lines:

```kotlin
implementation("com.anthropic:anthropic-java:3.27.0")
implementation("com.anthropic:anthropic-java-mcp:3.27.0")
```

**Rule 4: pick the artifact for the platform.** Every cloud platform has its own add-on. The declaration follows the pattern above, with that platform's artifact name where `anthropic-java-mcp` appears.

**Rule 5: check the JDK before adding the MCP helpers.** The core library requires Java 8 or later. Confirm the Java version that `anthropic-java-mcp` requires separately instead of assuming that it matches the core library.